A head of digital at a hotel group is open to a self-adapting website but needs to know where her staff would steer it and check its behavior. In Netomi's ADX Studio, the Agentic Digital Experience product that adapts a site to each customer as they browse, that place is Cortex, an interface powered by Claude. Netomi President Justin Wexler says digital teams do three things there: they direct the intelligence behind the site, explore how it behaves in different circumstances, and refine their priorities over time. Teams describe their business objectives in Cortex in natural language. Netomi CEO Puneet Mehta gives the reason such an interface exists: teams can't design every variation in advance, and they also can't give frontier AI unlimited discretion over a global brand.